# How to list the external sources connected to Claude chats

Sync sources bring external content into Claude chats. You can build a list of them from two activity types in the Claude Compliance API feed.

1. Request GET `/v1/compliance/activities` and use `activity_types[]` to select `claude_chat_sync_source_created` and `claude_chat_sync_source_deleted`.
2. Keep paging until `has_more` is `false`. A page can hold fewer than `limit` activities while more remain.
3. Key each record by `claude_chat_sync_source_id`, the tagged ID of the chat-scoped sync source.
4. Take the provider from the creation activity, which records that a source was connected. Its `provider` holds a name such as `github`, `slack`, `gmail`, `google_drive`, `google_calendar`, `asana`, `outline`, `salesforce` or `mcp_resources`. These are examples, so accept other strings.
5. Mark a source as disconnected when a deletion activity appears. Ignore that activity's `provider`, which is always `unspecified` for deletion events.

```python
connected, removed = {}, set()
for a in activities:  # all items collected from "data"
    sid = a["claude_chat_sync_source_id"]
    if a.get("type") == "claude_chat_sync_source_created":
        connected[sid] = (a["provider"], a.get("resource_descriptor"))
    elif a.get("type") == "claude_chat_sync_source_deleted":
        removed.add(sid)

remaining = {s: v for s, v in connected.items() if s not in removed}
```

The Python code reads `resource_descriptor` with `.get` because the field is optional and nullable. When present, it is a short provider-specific identifier for the external resource, `owner/repo` for a GitHub source or a file ID for a Google Drive source.

The descriptor captured at creation describes the resource that was first connected. The `claude_chat_sync_source_updated` activity has the same optional field, where it identifies the resource after the update, so include that type in the filter if your list should follow later changes.